The pipeline for a school-scheduling tool runs `terraform apply` on `customer-bucket-setup-gcs.tf` and asks Anthropic to check the bucket in the very next step. The developer wonders whether that is too soon.

It is. The file creates a Google Cloud Storage bucket for customer-owned storage in Enterprise Frontier Safeguards (beta), which holds a workspace's Sealed Safety Data in your own account. It also grants access to Anthropic's accounts, and you wait 10 minutes after the apply for those grants to take effect.

After the wait, either click **Test setup** in the Claude Console and watch for **Ready**, or activate the bucket through the Admin API. In the Python SDK, pass the `id` from registration:

```python
client = anthropic.Anthropic()

storage = client.beta.organization.external_storage.activate(
    "estrg_01SDCCSbTxrXDpWc1phhtcfK"
)

print(f"status: {storage.status.type}")
```

**Test setup** sends this same request. The status becomes `available` when every check passes.